After two translation startups merged, their instruction folders for Claude landed in one repository. Half are named like `checking-glossaries` and the rest like `subtitle-export` or `format-captions`. New hires keep a spreadsheet just to find the right folder.

These folders are Agent Skills on Claude Platform, each named in the `name` field of its `SKILL.md` frontmatter. Gerunds, noun phrases and action-oriented names are each acceptable, but the pattern should stay consistent within a collection. Choosing the suggested gerund form gives `checking-glossaries`, `exporting-subtitles` and `formatting-captions`.

One pattern makes four things easier:

- referencing Skills in documentation and conversations
- understanding what a Skill does from its name alone
- organizing and searching through multiple Skills
- maintaining a professional, cohesive skill library